From the command line, fetching a user's membership record in a Workspace takes three shell variables: `WORKSPACE_ID` for the Workspace, `USER_ID` for the user and `ANTHROPIC_API_KEY` for the key. With those set, run:

```bash
curl https://api.anthropic.com/v1/organizations/workspaces/$WORKSPACE_ID/members/$USER_ID -H 'anthropic-version: 2026-10-21' -H "Authorization: Bearer $ANTHROPIC_API_KEY"
```

This curl command sends a `GET` request to the Claude API endpoint named Get Workspace Member.